The noise band sets the bar that a new prompt variant must clear in an eval-driven Claude cost-reduction search. It is the range within which eval results vary by chance, so a variant beats the incumbent (the best prompt so far) only when its margin is larger than that band. A narrower lead is scored as a miss, the same as a loss. After two misses back to back, the prompt rounds end, even if the cap of about 3-4 rounds per model has not been reached.